**In the ai-governance-legal escalation matrix, is a regulator inquiry really the one issue that gets escalated every time?**

Correct. The escalation matrix in the practice profile template of ai-governance-legal (Anthropic's claude-for-legal repository) marks a regulator inquiry "Always", with the placeholder "GC + you immediately". Each of the other five issues has a specific trigger:

- A standard-tier use case escalates when the risk tier is ambiguous.
- An elevated-tier use case escalates when it falls outside approved categories.
- A high-tier use case escalates for a new consequential AI product, biometric use or automated adverse decision.
- A vendor AI incident escalates on data exposure or a model failure affecting customers.
- Employee AI misuse escalates when a policy violation carries legal exposure.